**Q: I'd assumed strong safeguards on AI products mostly shut attackers out. Isn't that so?**

Not according to Anthropic's July 2026 article on Outtake, an AI cybersecurity platform. It says that even with strong safeguards and controls, bad actors can mask their use of AI in seemingly benign purposes that hide malicious intent. It gives three examples: code generation platforms can create convincing login portals, agentic go-to-market tooling can power the distribution of phishing attacks, and image generation capabilities can spoof identity. Traditional cybersecurity defenses, it adds, struggle to keep up.

Outtake founder and CEO Alex Dhillon says AI changes both speed and depth: "The average attack is not only executed faster because of AI, but it also captures deeper access due to AI".